Sign-ups at a knitting-pattern assistant fail at one step: creating the per-user record on Claude Platform on AWS is refused. The service role's IAM statement allows `CreateUserProfile`, and its `Resource` is the app's workspace ARN:

```text
arn:aws:aws-external-anthropic:{region}:{account-id}:workspace/{workspace-id}
```

That `Resource` is the problem. User profile actions are account-scoped, so a statement pointing at a workspace ARN does not grant them. The rule covers `CreateUserProfile`, `GetUserProfile`, `ListUserProfiles`, `UpdateUserProfile`, `DeleteUserProfile`, and `CreateUserProfileEnrollmentUrl`. `ListWorkspaces` is account-scoped in the same way and would fail under that statement too.

The developer moves `aws-external-anthropic:CreateUserProfile`, along with any other account-scoped action the service calls, into a statement with `Resource: "*"`. After that the policy grants `POST /v1/user_profiles`.